**Q: We finished SSO for Claude last week and I assumed anyone who can sign in through our identity provider would become a member. New hires aren't showing up. Is something broken?**

Your organization may still be on Invite only, the default provisioning mode for Claude and Claude Console organizations. In that mode, single sign-on (SSO) access alone doesn't add anyone. A new member can join only after an existing member invites them.

Everything else under Invite only is manual too: users are added and removed directly in Claude or Console settings, and roles and seat types are changed by hand. To have people join at first login, switch the **User provisioning** setting to Just-in-time (JIT), but assign all users to the Anthropic app in your identity provider before saving, or the unassigned ones will be deprovisioned.